**I'm documenting the blind spots in our Access Transparency setup on Claude Platform. Does where the data is stored make any difference?**

It does. On Claude Platform (the Claude API), Access Transparency has no record for data held in customer-owned storage. The feature normally writes an `anthropic_access` activity to your Compliance API Activity Feed when an Anthropic employee views your retained covered content, but data in customer-owned storage is excluded from that. List it as outside the feature's scope in your documentation, and don't expect the Activity Feed to contain Access Transparency records for that data.